Automatic tool execution, request/response handling and conversation state management come from the beta tool runner in seven Claude SDKs: Python, TypeScript, C#, Go, Java, PHP and Ruby. A Rust project has no such helper to call, so it runs the tools Claude requests, returns their results and tracks the conversation itself. That approach is the manual tool-use loop.